For taking actions in connected apps, Claude has two execution tools, `execute_zapier_read_action` and `execute_zapier_write_action`, whose names separate reading from writing. Three more tools carry action names: `discover_zapier_actions`, `inspect_zapier_actions` and `enable_zapier_action`. These five action tools are part of the tool list published for the Zapier connector in the Claude marketplace, which links Claude to 10k+ apps.